**Q: Can Claude Code show our gateway's models in `/model` without us listing them by hand?**

Yes, through gateway model discovery. If `ANTHROPIC_BASE_URL` points at a gateway exposing the Anthropic Messages format, Claude Code can call that gateway's `/v1/models` endpoint at startup and put the returned models in the `/model` picker. The feature is off until `CLAUDE_CODE_ENABLE_GATEWAY_MODEL_DISCOVERY=1` is set. One exception catches people out: when you or your administrator set `replaceBuiltInOptions` in a `modelPicker` lineup, Claude Code keeps the discovered models hidden from the picker.